Priya sells hand-dyed scarves from her spare room and runs her shop on Shopify. She has no business partner and no consultant, and she wants advice that reflects her own store instead of generic tips from a search engine.

Shopify built a tool for this: Sidekick, an AI-enabled commerce assistant. An Anthropic customer case study reports that Sidekick runs on Anthropic's Claude hosted on Google Cloud. It draws on Shopify's knowledge, context and data, which lets its support be highly personalized across a wide range of tasks. Priya talks to it in ordinary conversation, and it uses advanced reasoning to give what the case study calls expert-level commercial guidance. Shopify intended it for merchants of all sizes, to help them get more done faster, so a one-person scarf business is among the merchants it serves.